**Starting Azure Key Vault CMEK setup in claude.ai**

For Claude Enterprise, the Claude side of customer-managed encryption key (CMEK) setup happens in claude.ai rather than the Claude Console. After clicking **Add key**, you give the key a **Display name**, pick **Azure Key Vault**, confirm by checkbox that you've read the CMEK documentation, and click **Continue**. Remember that an added key can't be removed or replaced. The button lives under **Encryption keys**, which you reach through **Organization settings** and its **Data and privacy** page.